**How to start a web project with the Zoom Video SDK UI Toolkit**

The Zoom Video SDK UI Toolkit supplies ready-made video chat components built on the Zoom Video SDK. These steps follow the toolkit reference in the video-sdk skill of the Zoom plugin for Claude, published in `anthropics/knowledge-work-plugins`.

1. Pick the sample that matches your framework. A React team opens `zoom/videosdk-zoom-ui-toolkit-react-sample` on GitHub, and an Angular team opens `zoom/videosdk-zoom-ui-toolkit-angular-sample`. Vue.js developers use `zoom/videosdk-zoom-ui-toolkit-vuejs-sample`. For Vanilla JS, the repository is `zoom/videosdk-zoom-ui-toolkit-javascript-sample`. Those four are the web frameworks for which the reference lists samples.

2. Install the toolkit from npm, where it is published as `@zoom/videosdk-zoom-ui-toolkit`:

```bash
npm install @zoom/videosdk-zoom-ui-toolkit --save
```

3. Import the module and its stylesheet. The stylesheet path in the reference uses `@zoom/videosdk-ui-toolkit`, which differs from the package name in the first line:

```javascript
import uitoolkit from "@zoom/videosdk-zoom-ui-toolkit";
import "@zoom/videosdk-ui-toolkit/dist/videosdk-zoom-ui-toolkit.css";
```

4. Consult the official documentation for the web toolkit, which Zoom hosts at https://developers.zoom.us/docs/video-sdk/web/ui-toolkit/.

5. Look at the toolkit's own GitHub repository, `zoom/videosdk-zoom-ui-toolkit-web`, when you want the web toolkit project itself rather than a framework sample. The npm listing for the package is at https://www.npmjs.com/package/@zoom/videosdk-zoom-ui-toolkit.